**"Citation check" in the launch-review memo**

"Citation check" closes the default memo template of the launch-review skill in Anthropic's product-legal plugin (claude-for-legal GitHub repository). It warns that any cases, statutes, regulations or enforcement actions in the review were generated by an AI model and have not been verified against a primary source. Before relying on a citation in a launch decision, the reader is told to verify it in a legal research tool (Westlaw, CourtListener or the firm's research platform) for accuracy, good law status and current enforcement posture. Citations tagged `verify` carry higher fabrication risk and should be checked first.